Kenji looks after the computers at a small law office. He fixed the sign-in mode of Claude Desktop on each partner's machine by editing that user's own saved configuration. A week later one partner had changed it back.

The key involved is `deploymentMode` (since version 4.16336.0), which decides whether the app runs only on the third-party (3P) setup (`3p`), only signed in to Claude.ai (`1p`), or as each person chooses (`any`). In a user's own saved configuration, the user can change the value, which is what happened here.

Kenji should deliver the key in an MDM profile instead:

```json
{ "deploymentMode": "3p" }
```

In an MDM profile, `3p` or `1p` blocks a move to an Admin Console organization, meaning one that configures Claude Desktop in the Admin Console. It also makes that profile the device's whole configuration.